**Why auto mode asks before reading someone else's artifact**

A prompt that appears before Claude reads an artifact belonging to another person is expected, even when auto mode is on. The Claude Code release of September 1, 2026, version 2.1.257, made asking first unconditional for any artifact that is not the user's own. It applied this in two kinds of session: Cowork sessions and claude.ai cloud sessions.